**Q: I'm going through the StockPilot workshop on multi-agent systems, so I assume writing alerts gets handed to a dedicated subagent. Is that how the notify-templates skill works?**

No, it asks for the opposite. The notify-templates skill in the StockPilot workshop (anthropics/cwc-workshops) says that notifications are "template fills, not creative writing", and it states in bold, "Do not spawn a subagent for this." Claude is told to take data it already has, fill the slots of the matching fixed template, and append the result to the outbox, the file `/mnt/user/sinks/outbox.jsonl`. A low-stock alert, for instance, comes from filling slots such as `{{sku}}`, `{{on_hand}}` and `{{days_cover}}`, with no second agent involved.